Proactive hunting against one's own environment is a use of AI agents listed in Anthropic's post "Preparing your security program for AI-accelerated offense" among the ways AI can assist with response times. Anthropic says the same kind of agent that can find vulnerabilities in source code can hunt for misconfigurations and indicators of compromise across an organization's telemetry. The hunt can run on the same cadence as the external attack-surface scan.